Two developers maintain a travel booking assistant on self-hosted Claude Managed Agents. One of them keeps a browser tab open all day and refreshes it to see whether any agent has been flagged for a problem. Both would prefer a message in their inbox.

The flags come from risk detection, the self-hosted Claude Managed Agents feature that reviews agents' recent sessions and lists the risks it finds. Risk detection can send email alerts, on one condition: email has to be set up on the server first. The order of work is therefore to configure email on the self-hosted server, then sign in to the console on that server with the `admin` role, select **Risk detection**, click **Turn on risk detection**, and choose the booking agents. Findings also appear on the **Risk detection** page in the console.